**Why Claude asks before fetching some web pages**

In tasks and chats in Claude Desktop on 3P (third-party deployments), a page can trigger a question when three things are all true: the user never named it, it came from no search, and no page on the same site linked to it. The mode changes who decides. A safety check makes the call in **Auto**, and **Skip all approvals** consults no one. Listing the host in its own entry removes the question. This is the behavior when `allowedEgressHosts` contains `{"host": "*", "tools": ["WebFetch"]}`.